**Q: What's the difference between `@claude review` and `@claude review once`?**

There is none. With Code Review, Claude's managed review service for GitHub pull requests, both comments start a single review and neither subscribes the pull request to push-triggered reviews. Post either one as a top-level pull request comment:

```text
@claude review
```

Use it when you want one review now, such as on a pull request in a repository set to **Manual**. In repositories set to **Once after PR creation** or **After every push**, it gets you another review right away. If you want later pushes to start reviews as well, comment `@claude review always` instead.